**Q: We get signed forms and training certificates from staff all week. Does the Paycor plugin for Claude only read from Paycor, or can it file documents too?**

It has a skill for filing documents. The Paycor WISE Assistant plugin, listed in the Claude plugin marketplace, includes `upload-to-wise`. The listing says this skill should be used whenever the user wants to put a document into their Paycor records.

Its example requests include "attach this certificate to employee Z" and "upload this signed form to Paycor", along with a request to file a W-4. Both of your cases, signed forms and certificates, match those examples. Questions answered from Paycor data go to a different skill in the same plugin, `ask-wise`.